# How the sign-in limits an unattended SSH session in Claude Desktop

An SSH session runs Claude Code on a remote machine, such as a dev box or cloud VM, while you control it from Claude Desktop on your own computer. The task can keep running there after you close your laptop, go offline, or quit Desktop, but it depends on a sign-in that doesn't last forever.

When you use a Claude account, Desktop signs Claude Code in on the remote machine for you. Once that sign-in expires, the running task either waits or stops.

The lifetime of the sign-in isn't the same for everyone. Some plans and organizations receive one that lasts up to 30 days. If yours qualifies, the longer sign-in arrives the next time you sign in to Desktop while an SSH connection is saved. Nothing in Desktop indicates whether you have it, so prepare according to the length of the task.

**Six hours or less.** Send your final message while Desktop is still open. After Claude begins responding, wait two minutes before you close the laptop or quit Desktop. That pause lets Desktop renew the sign-in.

**More than six hours.** Desktop has to be able to renew the sign-in while the task runs. Leave Desktop running and connected to the remote machine, and leave your computer awake and online with its lid open. A network loss can interrupt the connection, so log in to the remote machine, and to any jump host on the way to it, with a method that asks for no password, passphrase, or code. With such a login, Desktop can reconnect after the loss.